**Do the MCP helpers clean up tool definitions for me?**

*I'm new to Claude Managed Agents and was happy to find the client-side MCP helpers in the Anthropic SDK. Can I count on them to make my server's tool definitions valid as custom tools on a self-hosted worker?*

No, fixing invalid declarations is your job. The helpers, such as `async_mcp_tool()` in Python and `mcpTools()` in TypeScript, turn the server's tools into runnable tools for the worker. They preserve each name and description as the server supplies it, and most schemas go through untouched.

The Managed Agents API (beta) has its own rules for custom tools, covering names, descriptions, schemas and tool count. Wherever a declaration violates one, rename, trim or inline it yourself. A schema containing `$ref`, for instance, must be inlined.